**Is sending a request and watching it fail the only way to learn whether a model handles async tools?**

No. On the Claude API you can ask first. The Models API describes each model's capabilities, and the value to read is `capabilities.async_tools.supported`. It tells your code whether that model supports async tools, the Messages API feature in which you declare the wait tool and answer a slow call with a `tool_result` block whose `status` is `"running"`. A startup check on the configured model is one place to use it.

This check is for the Claude API. Other platforms can support a different set of models. Claude Opus 5.6, for example, has async tools on the Claude API but not on Microsoft Foundry (hosted on Azure).